Devon's team works in Google Cloud and signs in with `gcloud`. He wants to launch a job that condenses their agent's memory from recent conversations, and he is unsure where the workspace ID belongs.

On Google Cloud (Anthropic managed), that job is a Claude dream from the Dreams API (beta). The project and workspace IDs both go in the URL path, and a `gcloud` access token serves as the Bearer credential:

```bash
curl https://claude.googleapis.com/v1/projects/$ANTHROPIC_GOOGLE_CLOUD_PROJECT/locations/global/workspaces/$ANTHROPIC_GOOGLE_CLOUD_WORKSPACE_ID/invoke/v1/dreams \
    -H 'Content-Type: application/json' \
    -H 'anthropic-version: 2026-10-21' \
    -H 'anthropic-beta: dreaming-2026-04-21' \
    -H "Authorization: Bearer $(gcloud auth application-default print-access-token)" \
    -d '{
          "inputs": [
            {"type": "memory_store", "memory_store_id": "memstore_..."},
            {"type": "sessions", "session_ids": ["sesn_..."]}
          ],
          "model": "<supported model ID>"
        }'
```

The path uses the location `global`. The `dreaming-2026-04-21` beta header is required here too. Devon's memory store must not be archived, and the reply arrives with `status` set to `pending`.